Sending `POST /register` to an authorization server and receiving client credentials in return is how an MCP client performs Dynamic Client Registration. The 2026-07-28 Model Context Protocol specification for HTTP authorization deprecates it, keeping it for backwards compatibility where Client ID Metadata Documents are unsupported. A client that already holds a `client_id` for the server carries on with that existing value, and this branch of the flow is the pre-registered client case.